# Worked example: three settings through the Claude for Government Config chain

On the Config page of Claude for Government, a setting passes through the Anthropic default, the tenant, tenant-wide group settings, the organization and organization group settings, in that order. Each level starts from what the levels above it set. In this example only the tenant and one organization have saved values, and nothing is locked. A lock is a control that stops lower levels from changing a setting.

| Setting | Tenant | Organization |
|---|---|---|
| Network hosts | `a.example.com`, `b.example.com` | `c.example.com` |
| Session idle timeout | 30 minutes | 60 minutes |
| Connectors | Connector X | Connector Y |

**Network hosts resolve to `c.example.com` alone.** This list is a simple value, the kind that most settings have. A simple value is replaced at each level, and the most specific level that set it wins. The organization's list therefore replaces the tenant's list and is not merged with it.

**The idle timeout stays at 30 minutes.** It is a restriction, a limit that every level below the tenant may tighten but may not loosen relative to the levels above. The tightest value takes effect, so 60 does nothing. Had the organization entered 15, members would get 15 minutes. One exception applies: values set below a lock don't count, so a tenant lock at 30 would override even the 15.

**Connectors include both X and Y.** Connectors are a collection, which accumulates entries from each level. Plugins behave the same way.

The hosts row and the connectors row both hold multiple entries, yet the first is replaced and the second adds up, because the two settings are of different kinds.